*Pause vs. archive for a scheduled deployment in Claude Managed Agents. Which one for a project that's been cancelled for good?*

Archive fits, provided the cancellation really is final:

```
POST /v1/deployments/{deployment_id}/archive
```

ArchiveDeployment is terminal. The cron schedule stops, and the deployment becomes immutable, so its configuration can't be changed afterward.

Pausing, through `POST /v1/deployments/{deployment_id}/pause`, only suppresses scheduled triggers. It can be reversed, and it still permits manual runs. If there is any chance that the project returns, pause the deployment, because a pause can be undone and an archive cannot. Both calls are part of the Managed Agents beta and need `anthropic-beta: managed-agents-2026-04-01` over raw HTTP.